Choosing an output cap for a Claude API agent is a two-step lookup. First, open the Effort parameter documentation at the section for the model being called; if it recommends a value, that value wins. Otherwise use 64,000, the figure recommended for agentic work and published as the starting point when effort is `xhigh` or `max`, and stream the response. The request parameter that receives the number is `max_tokens`.